GitHub's OIDC token can stand in for an API key when a workflow manages Claude API resources with `ant apply`. The job fetches the token, extracts its `value` field with `jq`, and saves it to disk:

```bash
curl -fsS -H "Authorization: Bearer $ACTIONS_ID_TOKEN_REQUEST_TOKEN" \
  "$ACTIONS_ID_TOKEN_REQUEST_URL&audience=https://api.anthropic.com" \
  | jq -r .value > "$ANTHROPIC_IDENTITY_TOKEN_FILE"
```

Workload Identity Federation then depends on four environment variables for the `ant` CLI. The rule ID, prefixed `fdrl_`, goes in `ANTHROPIC_FEDERATION_RULE_ID`. The service account, prefixed `svac_`, goes in `ANTHROPIC_SERVICE_ACCOUNT_ID`. The organization goes in `ANTHROPIC_ORGANIZATION_ID`, and the token's path in `ANTHROPIC_IDENTITY_TOKEN_FILE`.